**I don't use a terminal. Can I get the Claude for Legal plugins running in the desktop app instead?**

Yes. Claude Cowork is the desktop app, and the QUICKSTART.md in Anthropic's anthropics/claude-for-legal repository gives three steps for installing there. First, install Claude Desktop from claude.com/download. Second, get access to Claude Cowork. Third, follow the instructions in the video that QUICKSTART.md links. The rest of the Cowork install is shown in that video, so open the file in the repository and watch it once you have Cowork access.